**Q: Which warning signs does dd-meeting-prep look for?**

The fourth step of the dd-meeting-prep skill, in the private-equity plugin of Anthropic's anthropics/financial-services repository, is titled "Red Flags to Probe". It tells Claude to flag specific areas to dig into during a due diligence meeting, based on what is known so far. The skill lists five categories:

- Inconsistencies in the CIM (confidential information memorandum) or financials
- Customer concentration or churn signals
- Management team gaps or recent departures
- Unusual accounting treatments
- Missing data room items

The items Claude flags then appear in the red flags part of the one-page meeting prep document that the skill produces.